**How one added word can remove the caching benefit in the Claude API**

A developer sends a long prompt to the Claude API, then sends it again with "please" inserted near the top. The second request gets none of the saved work, and Claude processes all of it afresh. Reuse depends on an exact match of all content from the start of the request through the block marked as the cache breakpoint (the one carrying `cache_control`). Breaking that match is called invalidating the cache, and it is a basic rule of Claude's prompt caching.